`/v1/organizations/analytics/usage` and `/v1/organizations/analytics/cost` are the two endpoints of the Usage and Cost Analytics API, launched in beta on October 29, 2026 with the `analytics-usage-cost-2026-08-24` header. They reported token usage and cost, respectively, and served Claude Console organizations and Claude Enterprise organizations alike. Results could be filtered and grouped by dimensions such as model, workspace, API key, and the user or service account behind each request.